The process-letter skill in Anthropic's Investment Banking plugin (GitHub repository anthropics/financial-services) lays out its workflow in five steps. Step 1 determines the letter type. Step 2 covers the initial process letter or the instructions for an indication of interest (IOI). Step 3 handles the final bid or second round letter, and Step 4 the management meeting invitation. Step 5 produces the output.